**Q: I just finished the setup interview for the Commercial Counsel plugin. Does it leave me staring at a blank prompt?**

It shouldn't. In Anthropic's claude-for-legal repository, the `cold-start-interview` skill of the commercial-legal plugin tells Claude, once the practice profile (the file recording your team's playbook) is written, to offer: "Want to see what I can help with?" If you say yes, Claude is to show a specific, tailored list of what the plugin does best in commercial contracts. The skill says this one offer solves two things: the cold-start problem, where the user doesn't know what to do first, and the value-prop problem, where the user doesn't know what the plugin can do. The step is skipped if you already named a concrete first task during the interview.